**Q: I tried the Console sign-in without an API key just to see what it did, and now my claude.ai login in Claude Code is gone. Is that a bug? And how do I back out?**

That's expected behavior. Signing in to Claude Code with a Claude Console account without an API key (v2.1.242 or later) signs you out of any claude.ai login stored on the machine.

To undo the keyless sign-in, run this at the Claude Code prompt:

```
/logout
```

The command removes the credential that the keyless sign-in wrote and also revokes it. Logging out resets your first-launch setup state too, so the next time you run `claude` it walks you through login and setup again, and you can log in with your claude.ai account there.